**If I report an scvi-tools bug, pasting the last line of the error message should be enough, shouldn't it?**

No. The scvi-tools troubleshooting guide in Anthropic's bio-research plugin asks for the full error traceback, and it lists three other items alongside it. A report of an scvi-tools issue should include:

- the scvi-tools version, which you can read from `scvi.__version__`
- the Python version
- the full error traceback
- a minimal reproducible example

To get the first item, import the package and print the attribute:

```python
import scvi

print(f"scvi-tools: {scvi.__version__}")
```

A report that holds only the final error line would therefore fall short on the traceback and leave out both version numbers and the reproducible example that the guide calls for.